# Issue, refresh and release compared in the legal-hold skill

The `/legal-hold` command in the litigation-legal plugin of Anthropic's claude-for-legal repository manages a legal hold, an instruction to named custodians to preserve material. Three of its modes each write a Word notice to the matter folder (`~/.claude/plugins/config/claude-for-legal/litigation-legal/matters/[slug]/`), a `history.md` entry, and a change to `_log.yaml`, the matter log.

| | `--issue` | `--refresh` | `--release` |
|---|---|---|---|
| Document | `legal-hold-v1.docx`, via the `docx` skill | `legal-hold-v[N].docx`, next version number | `legal-hold-release.docx` |
| Notice | Full hold notice | Reaffirmation with current scope, asking for re-acknowledgment | One formal paragraph |
| `_log.yaml` | Fills the whole `legal_hold` block | Updates `last_refresh`, `next_refresh`, and `custodians` if changed | Sets the `released:` date |

Issuance establishes the record. Its history entry, titled "Legal hold issued", notes the custodians, the scope in one line and the next refresh date. The log block receives `issued: true`, `issued_date`, `scope`, `custodians`, `last_refresh` set to the issue date, `next_refresh` defaulting to six months on, and `released: null`.

Refreshing maintains it. The mode runs when `next_refresh` has fallen before today or on manual request, at a six-month default cadence that a matter can adjust. It collects scope changes (new discovery topics, custodians or systems), custodian additions and removals, and re-confirmation language. The notice begins "This is a reaffirmation of the legal hold originally issued [date]."

Release closes it, and needs three inputs: confirmed release authority (usually the signer or general counsel), a release date, and a retention instruction such as normal retention, a defined further period, or archiving.